**One feature on Haiku, two on Sonnet**

Two Claude models are split across three features of one workflow automation platform. Claude Haiku sits behind the feature for data transformation, Automatic Transform Mode. Claude Sonnet drives the other two: Workbench, a chat-based copilot, and Agents, which supports fully or partially agentic workflows. The platform is Tines, and this division of models among features is reported in Anthropic's customer case study on it.